**.NET upgrade to `Anthropic` 13.0.0: where does `ApiKey` end up?**

*Reviewing a PR that bumps the NuGet packages. We set `ApiKey` on a few different options classes, and I want to know which ones alter the outgoing header.*

Version 13 of the Anthropic C# SDK uses Claude API version `2026-10-21`, and it sends `ApiKey` on `AnthropicClient` and `ClientOptions` as `Authorization: Bearer <key>`. A key from the `ANTHROPIC_API_KEY` environment variable goes the same way. `AuthToken` already used that header.

For AWS, the change arrives with the `Anthropic.Aws` release that depends on v13. There, `ApiKey` in `AwsClientOptions` and `ANTHROPIC_AWS_API_KEY` become bearer tokens too.

Two classes are unaffected: `AnthropicFoundryApiKeyCredentials` keeps sending `x-api-key`, and `ApiKey` in `MantleAwsClientOptions` was a bearer token already.